**Q: My team feels stretched and I need to work out whether we should hire. What does Anthropic's Operations plugin offer for that, and what do I feed it?**

The relevant command is `/capacity-plan`, part of the Operations plugin in the anthropics/knowledge-work-plugins repository. It plans resource capacity through workload analysis, headcount modeling and utilization forecasting.

```
/capacity-plan
```

For input, either upload team data or describe your resources. The command returns a utilization analysis, bottleneck identification and headcount recommendations. It runs standalone on the data or description you give it, and a connected project tracker can supply workload data.